**Cross-session memory visibility on `self_hosted` environments**

A `self_hosted` environment in Claude Managed Agents shares memory between concurrent sessions more slowly than a `cloud` environment does. Each self-hosted session works on a local copy that its SDK worker syncs at intervals. A write by one session becomes visible to another running session only once both have synced, which typically takes well under a minute. Cloud sessions, where Anthropic mounts the store as a live filesystem, see each other's changes almost immediately.